**How to set up prompt caching for a data analysis assistant**

This guide covers a Claude API assistant that runs calculations with the code execution tool, edits local files, keeps notes and occasionally calls one of many custom reporting tools. Prompt caching reuses the unchanged start of a request, ordered `tools`, `system`, `messages`.

**1. Mark the end of the always-loaded tools.** Put the breakpoint on the last entry in the `tools` array, which caches every definition from the first through the marked one:

```json
{
  "name": "list_datasets",
  "description": "List the datasets available in a project",
  "input_schema": {
    "type": "object",
    "properties": {
      "project": { "type": "string" }
    },
    "required": ["project"]
  },
  "cache_control": { "type": "ephemeral" }
}
```

**2. Add bash, text editor and memory with no extra caching work.** All three are standard client tools without any special cache interaction. Keep their definitions stable, since modifying tool definitions invalidates the entire cache.

**3. Load the reporting tools through tool search.** When an application needs tools on demand and cannot afford to break its cache, the tool search tool is the fit. Defer the reporting tools with `defer_loading` so that they stay outside the system-prompt prefix until they are discovered.

**4. Track the code execution container separately.** Its state and the prompt cache are independent, so cache figures in `usage` are no guide to what the container holds.

**5. Expect automatic 5-minute cache writes.** Code execution is a server tool. When a request has at least one `cache_control` marker, the API places a breakpoint on the server tool result before the next iteration of the agentic loop. That breakpoint always uses the 5-minute TTL, and its writes appear under `cache_creation.ephemeral_5m_input_tokens` even if your own markers use a 1-hour TTL.